**Q: I'd like to tweak how my agent team works in the Ship Your First Managed Agent workshop, like what the postmortem looks like. Which files can be changed, and do I edit them myself?**

You ask Claude Code, which makes the edit for you; the workshop's CLAUDE.md says participants do not edit files by hand. These optional changes are available after a part passes its check:

| Part | What it controls | File |
|---|---|---|
| 1 | What the commander is told | `prompts/commander.md` |
| 2 | How an investigator is briefed and what it hands back | `prompts/investigator.md` |
| 3 | What the team already knows | `memory-seed/*.md` |
| 4 | What the postmortem must contain and how it should look | `skills/postmortem-report/SKILL.md` |

For the postmortem's content or appearance, the change goes in the Part 4 skill file. The workshop is part of anthropics/cwc-workshops and teaches Claude Managed Agents.